**Q: Our events table has a few hundred million rows. If I profile it with `/explore-data`, are the numbers exact?**

Not by default. According to the `/explore-data` skill of Anthropic's Data Analyst plugin, profiling queries on very large tables, which it defines as 100M+ rows, use sampling by default. A table with a few hundred million rows falls in that range. The skill's tip is to "mention if you need exact counts," so state that requirement when you ask for the profile. The command itself takes a table name or file:

```
/explore-data <table_name or file>
```

If you say nothing about exact counts, expect the profiling queries on a table of that size to be sampled.